An application that continues a conversation after `stop_reason: "refusal"` may inform Claude Opus 5.6 that a request was declined. The model might then comment that the decision seems to be a mistake. Developers who want fewer comments like that should describe the refusal to the model with Anthropic's suggested wording, which is the recommended way to handle these disputed refusals.